**Am I right that context length was one of the reasons Brian Impact Foundation picked Claude as its LLM?**

That's correct, though it was not the only reason. When project director Soomin Syd Kim was selecting a large language model (LLM) for Brian Impact Foundation, she was drawn both to Anthropic's focus on safety and to Claude's capabilities, according to Anthropic's customer case study. Among those capabilities she singled out context length, and tied it to the material her team handles: "Claude's long context window was significant for us because we process a lot of news articles."